# Worked example: validating a Claude Code plugin one fix at a time

A developer has a Claude Code plugin in `my-plugin/` that ships a skill, defined in a `SKILL.md` file. She checks it with the validator, repeating the command after every change.

**Run 1.** She mistypes the directory name:

```shell
claude plugin validate ./my-plugn
```

The result is `File not found: <path>`, the message for a path that doesn't exist or has no manifest. The command belongs at the plugin root, the directory that contains `.claude-plugin/`.

**Run 2.** With the spelling corrected, she sees `No manifest found in directory. Expected .claude-plugin/marketplace.json or .claude-plugin/plugin.json`. She never wrote a manifest, so she creates `.claude-plugin/plugin.json`.

**Run 3.** The validator prints `Path is a file; skills entries must be directories containing SKILL.md`. Her `skills` entry names the file. An entry has to name the parent directory, and since her `SKILL.md` sits at the plugin root, she sets it to `.`.

**Run 4.** Next comes `YAML frontmatter failed to parse: <error>`. Validating a plugin directory checks the YAML between the `---` delimiters in skill, agent, and command files, so she repairs that block. Had it been absent, she could have seen `No frontmatter block found`, a warning that fails validation only under `--strict`.

**Run 5.** One message contains `differ only by letter case or Unicode form`. Like `Windows can open this path as another file`, it marks a path that can open a different file on another operating system. She renames as instructed.

**Run 6.** No errors are printed. A run with errors shows `Found N errors` and `Validation failed` and exits with code 1. Inside a session, `/plugin validate ./my-plugin` performs the same check.